Revenue growth, margin trends, leverage and earnings trajectory are the four items that the `/research-equity` command pulls out when it looks at a company's financial history. The look-back window is the last 3-5 fiscal years. In the partner-built LSEG Financial Analytics Plugin, published in Anthropic's financial-services repository, this is the third step of the command's workflow, and the data comes from a call to `qa_company_fundamentals`.